**Building up a block's references while the answer streams**

A chat interface that streams Claude Messages API output does not receive a text block's citations as one finished list. They come individually, each wrapped in a `content_block_delta` event, and the client adds each new arrival to the `citations` list on the current `text` block. A stream handler recognizes these events by checking the delta's `type`, which for a citation is `citations_delta`.